**Q: Zoho Show plugin, text on slides: one tool for wording and formatting, right?**

No, there are two. The Zoho Show plugin for Claude, a Claude marketplace plugin for creating, editing and managing presentation decks, lists `createSdkPresentationSlideTextEdit` and `createSdkPresentationSlideTextStyle` as separate slide text tools. One is named for editing text and the other for styling it. Both begin with `createSdkPresentationSlideText`, and they are the only two of the plugin's 24 listed tools with that prefix. Text inside table cells has its own tools in the plugin's table group, namely `createSdkPresentationSlideTableEditcelltext` and `createSdkPresentationSlideTableSetcelltext`.